**Moving from a cloud environment to a self-hosted sandbox: does `bash` behave the same?**

*Experienced with Claude Managed Agents async tools in the cloud, first time self-hosting.*

Shell handling differs between the two in this beta (header `managed-agents-2026-04-01`).

In a cloud environment, every script of a thread shares that thread's shell. The server can delay a `bash` call until the running one ends, even if another script made it. A call waiting for your confirmation doesn't hold the shell, so later calls can go ahead of it.

In a self-hosted sandbox, several `bash` calls can be open at once, and the worker determines which shell runs each. Revisit anything that relied on commands queuing for one shared shell.